**Q: Our approval dialog just says "Claude wants to run javascript_exec. OK?" Is that enough for the operator?** *I'm fairly new to the browser toolset and kept the dialog short on purpose.*

It leaves out most of what the person needs. In the browser toolset class (beta, Claude Python and TypeScript SDKs), `confirm` is the callable that the SDK invokes before a call runs. When yours asks a person, display three things: the member (the browser action's name), the URL of the page, and the input of the call.

Don't paste the last two in raw. The URL and the input can both carry text that came from the page, so escape every character outside printable ASCII in them before they reach the dialog. In Python, `json.dumps(value, ensure_ascii=True, indent=2)` renders a value as JSON with those characters escaped.